**Pairing session: why five branches come before the first tool call**

Two engineers were reading a manual streaming loop for the Claude API, written with the Anthropic Python SDK. In it, `response` came from `stream.get_final_message()`.

```python
if response.stop_reason == "pause_turn":
    messages.append({"role": "assistant", "content": response.content})
    continue
if response.stop_reason == "schema_enforcement_failed":
    raise RuntimeError("output never matched the schema")
tool_uses = [b for b in response.content if b.type == "tool_use"]
if response.stop_reason in ("end_turn", "refusal") or not tool_uses:
    break
if response.stop_reason == "max_tokens":
    raise RuntimeError("tool input truncated; retry with a higher max_tokens")
if response.stop_reason != "tool_use":
    raise RuntimeError(f"stopped early: {response.stop_reason}")
```

*Junior:* Couldn't we run whatever `tool_use` blocks are present?

*Senior:* Their presence proves little. A `refusal` can end a block in the middle of its input. Hitting `max_tokens` can leave half an input that still parses. We break on the first and raise on the second, where a larger `max_tokens` is the fix.

*Junior:* Why is `pause_turn` at the top?

*Senior:* It means a server-side tool used up its iteration limit, and the work should go on. We append the assistant content, send again, and add no `tool_result` message. If the `not tool_uses` test came earlier, a paused turn without `tool_use` blocks would end the loop.

*Junior:* And `schema_enforcement_failed`?

*Senior:* That stop reason says the output never matched the schema. We treat it as a failure, raise, and execute nothing. It also sits above the `break`, so it cannot pass as a normal finish.

*Junior:* A text-only answer that hits the token limit?

*Senior:* It has no tool blocks, so it breaks before the `max_tokens` check.

*Junior:* The last branch looks like a catch-all.

*Senior:* It is one. Any remaining value other than `tool_use` raises, so tools run only on a `tool_use` stop.